**`~/.ccd/t/` on Linux and macOS hosts for Claude Desktop SSH remote sessions**

`~/.ccd/t/` is a folder in the SSH user's home directory that holds Claude Code's temporary files, for example pasted images and background task output. It's used on a Linux or macOS host for Claude Desktop SSH remote sessions when Claude Code can't use its own folder in the host's temporary directory. Restarting the host doesn't clear `~/.ccd/t/`.